**CLI sign-in, Workload Identity Federation and Developer API keys**

CLI sign-in, Workload Identity Federation and Developer API keys are three ways to authenticate to the Claude API, and each fits a different place where code runs. Signing in with Anthropic's CLI, `ant`, suits your own machine. Workload Identity Federation suits CI or a server that has an identity provider. A Developer API key covers what is left when neither works, such as a tool that needs a key.